**What status code should my error handler expect when the `fallbacks` field is wrong?**

*I'm writing one catch block for server-side fallback mistakes on the Claude API. Does each mistake get its own status?*

A single branch covers them. Server-side fallback is the beta feature that has the API retry a refused request on another model, and errors on its `fallbacks` field arrive as HTTP 400 responses of type `invalid_request_error`. A missing beta, a model that isn't a permitted fallback, a duplicate entry, a list that is too long and an unsupported field on an entry all share that status and type.

To tell them apart, log the message text. A missing beta, for example, reads:

```text
fallbacks: Extra inputs are not permitted
```